"Runs on your computer" is the label attached to one component of a plugin in the Claude plugin marketplace that gives read-only access to Treblle data. That locally running component is itself named Treblle. It comes alongside a second component, api-discovery, and both are included in the Treblle plugin.